A Python program that listens for Zoom RTMS webhooks has three steps in the example from the partner-built Zoom plugin (anthropics/knowledge-work-plugins). It loads environment variables with `load_dotenv()`, registers a handler that pulls `event` and `payload` out of the webhook dict, and runs the webhook server's main loop. The registration is done with the `@rtms.onWebhookEvent` decorator and the loop with `rtms.run()`, both from the Zoom RTMS Python SDK, which is brought in with `import rtms`.

```python
import rtms
from dotenv import load_dotenv

load_dotenv()

@rtms.onWebhookEvent
def handle_webhook(webhook):
    event = webhook.get('event')
    payload = webhook.get('payload', {})

rtms.run()
```